**Writing a Claude plugin's contents yourself in the app**

*I've already drafted the wording for every skill and command I want in my plugin. I'd prefer not to have Claude interview me and write its own version. Is there a direct way in claude.ai?*

Use **Create a plugin**, the other item in the **Add** menu on the your plugins page in claude.ai or the Claude desktop app. It begins with a form asking for the plugin's name and what it helps with. After that you write the plugin's skills, commands, and connectors in an editor. It's the better choice when you already know what each piece should say, whereas **Create with Claude** fits people who can describe the task but don't want to write skill files.